**DATE_TRUNC across SQL dialects**

`DATE_TRUNC` truncates a date to a unit such as the month, and its argument order varies by dialect, according to the SQL dialect reference in the data-context-extractor skill of the data plugin in Anthropic's knowledge-work-plugins repository. BigQuery puts the column first and leaves the unit unquoted. Snowflake and Databricks put a quoted uppercase unit first, and PostgreSQL/Redshift is shown with a quoted lowercase unit first. For MySQL the reference gives `DATE_FORMAT` for truncation instead.

```
BigQuery:              DATE_TRUNC(date_col, MONTH)
Snowflake, Databricks: DATE_TRUNC('MONTH', date_col)
PostgreSQL/Redshift:   DATE_TRUNC('month', date_col)
MySQL:                 DATE_FORMAT(date_col, '%Y-%m-01')
```